Structured outputs are Claude Platform's answer to the task of turning free-form text into named fields. A request that uses the feature carries a JSON schema, and the response Claude returns follows that schema, which lets application code read each field by name. An invoice is a typical input: its number, date, customer name, line items and total start out as lines of text and come back as separate values. The feature is stable and works with supported models such as `claude-opus-5-6`.